**A colleague mentioned Quill, Playbooks and Inbox, and I assumed they were Anthropic products because they came up at a Claude event. Is that right?**

No, those three names belong to AirOps. Quill, Playbooks and Inbox together make up AirOps Next, which AirOps built. The link to Anthropic lies in the foundation: AirOps Next was built on top of Claude Managed Agents and the Claude Agent SDK. That is how the names came up at Code w/ Claude 2026, where the session "How AirOps chases friction to build AI products with Claude" shared lessons from building AirOps Next on those two tools.